**I've been reading the chat-sdk example in anthropics/claude-quickstarts and can't tell which file actually connects the chat to the agent. Where does that happen?**

Look at `src/managed-agents.ts`. In the Chat SDK × Claude Managed Agents quickstart, it is the bridge between the chat surface, which Vercel's Chat SDK owns, and Claude Managed Agents, which runs the research analyst server-side. Three things live in it: the turn loop, the token previews and the session ownership check. Token previews (`event_deltas`) are what let a reply stream token by token. They are gated per organization while the 2026-07-01 Managed Agents update rolls out; without the gate, everything still works and replies arrive whole instead of streaming.